**When a federation rule changed, and which actor changed it**

For each of three events in a federation rule's life, the Claude API reports a time together with an actor ID. Creation is covered by `created_at` and `created_by_actor_id`, updating by `updated_at` and `updated_by_actor_id`, and archiving by `archived_at` and `archived_by_actor_id`. Example timestamps look like `2024-10-30T23:58:27.427722Z`. All six fields belong to the `FederationRule` object in the 200 response of Update Federation Rule, `POST /v1/organizations/federation_rules/{federation_rule_id}`.